**Worked example: DoorDash's 3 to 5x challenge**

**The target.** DoorDash co-founder and CTO Andy Fang told Boris Cherny, creator of Claude Code, in an Office Hours conversation that he had challenged his entire team to use AI to finish projects in 3 to 5x less time. He set the challenge after Claude had been widely adopted across the organization and DoorDash was seeing what he described as massive increases in throughput.

**Applying it.** Fang illustrated the target with a 12-week project.

- Duration the previous year: 12 weeks.
- Target with AI: four weeks at most.
- Ratio: 12 divided by 4 is 3, the low end of the range.

**A reported result.** Fang cited one real case, a massive code migration.

- Historical effort: four engineers working for more than a quarter.
- Actual effort: one engineer working for three weeks.

Both the headcount and the calendar time fell, by Fang's account.

**What the constraint reveals.** A tight time limit, Fang said, is eye-opening about the types of challenges people meet. A lot of them involve how people use coding agents. Others involve how people use standardized skills, whose purpose in his description is to let everyone get the learnings of the most prolific people.

**Who does the work.** Engineers are not the only participants in development at DoorDash. Fang said a lot of the company's best teams have designers and product managers embedded directly in the software development cycle, and all of them use Claude.